Claude Code's model list, the menu opened with the `/model` command, dropped Claude Sonnet 4.6 on the Pro, Max, and Ultra plans. As of December 17, 2026, Sonnet 4.6 no longer appeared there and could not be selected by users on those plans. Claude Code on Team and Enterprise plans was not affected. Anthropic recommends Claude Sonnet 5.5 as the model to use in its place.